Every question a new employee had to ask marks a gap in the company's knowledge base, and for only about a month that person is the best SOP (standard operating procedure) auditor the business will ever have. Their first-weeks questions are therefore worth gathering into a running list for the owner. A second step improves the next hiring rubric by recording which criteria predicted performance and which did not matter. Both follow-ups, meant for when the hire is settled, are recommended under "Closing the loop" in the hiring-screener skill of Anthropic's Small Business plugin.